**Using Ultracode without xhigh effort**

Running at an effort level other than xhigh with Ultracode on became possible in Claude Code 2.1.284, which stopped Ultracode from forcing xhigh. The setting now remains on whichever effort level is chosen. VS Code users see "· Ultracode" on the model pill at every level and control it from a switch beneath the Effort slider, which took the place of the slider's former Ultracode stop. In `/effort`, pressing Tab flips the separate toggle, and so does this command:

```
/effort ultracode [on|off]
```